**When pricing keys for the Usage page do not decide the estimate**

An administrator of Claude Desktop on 3P (third-party) may set `inferenceModelPricingEnabled`, `inferenceModelPricingMultiplier`, and `inferenceModelPricing` (all since version 1.37937.0) and find that the Usage page's estimated cost does not follow them. One place to check is Claude Code's managed settings. The on/off switch, the multiplier, and the per-model rate list are all outranked by a setting there named `modelPricing`, which has priority over the three keys.